**Timeline: how Claude spread through Impel**

Anthropic's customer story on Impel, which makes vertical AI for automotive dealers and OEMs, describes the company's adoption of Claude in the following stages.

1. **Engineering starts.** Product and engineering teams adopted Claude Code, and features began shipping faster than customer-facing reps could learn them.

2. **Use widens.** Engineers shared what they had built, and Impel saw applications far beyond product development. Chief of Staff Benjy Kest said that a company trusted by thousands of automotive dealers "needed powerful models without compromising company or customer data."

3. **Candidates are ranked.** With Claude in 400-plus hands, leadership collected close to 100 agent candidates and cut the list to less than 40. Each was mapped to one of six root-cause clusters, and the clusters were scored and placed in buckets labeled fund-now, back-half, or next-year.

4. **Business reviews get faster.** Account reps had spent 3 to 4 hours hand-assembling each monthly business review for dealers. They now build one in about 30 minutes, because Claude drafts the brief straight from Snowflake and surfaces the moments worth spotlighting.

5. **A record is set.** Those briefs helped the account team deliver close to 1,000 reviews in one week, a company record.

6. **The cycle repeats.** Every month, leadership scores the agent portfolio again in light of whatever new problems Impel is seeing. The goal the team is working toward is an agent for every job, department, role, and process.